A failed `mkdir /workspace` while setting up a self-hosted Claude Managed Agents (beta) worker on a Mac has a simple cause: the directory would sit on the root volume, and macOS keeps that volume read-only. Pick a writable location as the worker's working directory, for example `workspace` under your home directory. The `ant` CLI worker takes that path through `--workdir`. If sessions will use memory stores, the macOS host has to be prepared beforehand.